The transcripts role gives Anthropic write, list and permanent-delete access under `transcripts/` in a Claude Enterprise Frontier Safeguards (EFS) Amazon S3 bucket, with no ability to read a transcript. Every session declares its job in a source identity, which CloudTrail records. For this role the identities are `anthropic-efs-transcripts`, `anthropic-efs-transcripts-removal` and `anthropic-efs-transcripts-check`. The role is among seven that each bucket setup creates, used or not, so a later decision about what the bucket keeps needs no update to the setup.